**Can staging replay an unfinished answer from production?**

A sports analytics team wants to debug a half-written season recap. Production and staging live in separate Google Cloud projects, and an engineer plans to copy the saved continuation value into staging and finish the recap there.

That value is a resumption token from Resumable Messages, the beta feature (header `resumption-2026-10-08`) for continuing a stopped turn. A token has a scope: in general, only the organization and workspace that received it can use it. On Claude Models on Google Cloud (Google managed), the Google Cloud project stands in for both the organization and the workspace. Staging therefore can't use a token issued to production.

The engineer needs to send the resuming request from the production project, and within the token's lifetime, which is 24 hours after the response that returned it.